**Claude for Financial Advisors: what happens to a value from a prospect's statement when it lands in a table or spreadsheet?**

Two handling rules apply, both part of the untrusted-content rule written into the plugin's extracting agents and its `post-meeting` and `compliance` skills. When a value taken from third-party content goes into a table cell, it is escaped. In a spreadsheet conversion, the value is stored as text and never as a formula. Third-party content here covers prospect statements, client emails, CRM notes and testimonials, which Anthropic's README for the plugin says to treat as untrusted.